**Which side of MCP must validate, limit, and sanitize tool calls**

Checking every input a tool receives, controlling access properly, limiting the rate at which tools are invoked, and sanitizing what tools return are the four protections that the Model Context Protocol (MCP) makes obligatory around tool use. A tool that queries a database or calls an API falls under them like any other. Specification version 2026-07-28 states each as a MUST in its security considerations for tools and assigns them to the MCP server.